Checking citations is most of a litigation paralegal's week. Today he must confirm the page number for a passage in a long patent filing, part of which exists as scanned pages, and the text is too long to take in at once.

The Ex Parte connector for Claude, used with an Ex Parte Enterprise account that has MCP enabled, handles this kind of reading. It lets users get source documents in Claude and read passages with page references, which gives him the page to cite. It lets them inspect supported scanned-page images, so he can look at a scanned page where it is supported. Longer source text can be continued in sections, one part after another. All of this is subject to record permissions and document availability, so some filings may be out of his reach.